Some plugins are best left to each member's choice: visible to people in the organization, installed by those who want them, and removable afterward. In a Claude Team or Enterprise organization, an Owner gets that behavior from the plugin's availability setting, found under **Default access** in the plugin's row menu in **Organization settings**. The value that lists a plugin for members to find, install and remove themselves is **Available to install**.